Buildkite is a plugin in the Claude plugin marketplace, listed at claude.com/marketplace/plugins/buildkite. It supplies the official Buildkite skills for AI coding agents. The listing names Claude Code and Cursor as agents that the skills are for, and it extends the description to "other AI coding agents" as well, so the skills are not described as being for Claude Code alone.